Two kinds of state should stay apart in a macOS app that uses the Zoom Video SDK: the render state for views and windows on one side, and the transport/session state on the other. That separation is recommended by the design guidance in the Video SDK skill of the Zoom plugin, a partner-built Claude plugin for planning, building, and debugging Zoom integrations, published in Anthropic's knowledge-work-plugins repository.